A survey-analysis vendor has Anthropic's approval and an unpacked Terraform module, and needs a bucket for Claude traffic on the US multi-region endpoint. For Enterprise Frontier Safeguards (EFS) on Claude models on Google Cloud (Google managed), in beta (Preview), the developer saves this `main.tf` next to the `module` folder:

```hcl
module "anthropic_cms" {
  source           = "./module/cms-setup"
  project_id       = "BUCKET_PROJECT_ID"
  anthropic_org_id = "YOUR_ANTHROPIC_ORGANIZATION_ID"
  contents         = "records_transcripts_cases"

  buckets = {
    us = {
      name           = "YOUR_BUCKET_US"
      location       = "us-west3"
      endpoint_group = "us"
    }
  }
}

output "anthropic_enrollment" { value = module.anthropic_cms.enrollment }
```

The organization ID comes from the Claude Console's organization settings. The `buckets` map takes one entry per region, a region being a group of endpoints, so adding EU traffic would mean a second entry. These commands create the bucket:

```bash
gcloud auth application-default login
terraform init
terraform plan -out=efs.plan
terraform apply efs.plan
```